**Locations for Claude on Google Cloud**

`global` is the location used by Claude Models on Google Cloud (Anthropic managed), the offering in which Anthropic operates the Claude API. The other offering, Claude Models on Google Cloud (Google managed), is operated by Google within Agent Platform and has three kinds of endpoint: a global one, a multi-region one, or a regional one.